**What is this long `mcp__...` thing in my Claude Code tool list?**

*Newbie question, sorry! I see `mcp__claude-platform-docs__search_docs` and can't work out how to read it.*

You're looking at the full name of a tool from the Claude Platform docs MCP server, the recommended way to read live Claude Platform documentation. In Claude Code, the full name starts with `mcp__`, followed by the server name. In your example the server is `claude-platform-docs`, and the tool at the end is `search_docs`. The middle part matters most. A server name containing `claude-platform` is what marks the tool as belonging to the Claude Platform docs MCP server, and a `search_docs` tool under any other server name is not this server's.